**Did I miss a flag that exposes the workflow definition?**

*New here. In Claude Managed Agents (beta), my agent writes its own dynamic workflow and runs it. Surely I can fetch that text somehow?*

The Claude API returns the workflow on no stream and no endpoint, so you haven't overlooked anything. Two kinds of information are readable. One is the names and descriptions of the run and its phases, which arrive in the `workflow_run.created` event. The other is what the workflow gave each thread, the isolated event stream in which one agent works: its first input and, for an agent that the workflow defined, its `system` prompt. To see the workflow itself, you ask the agent to print it, which is a paid turn and gives you the agent's copy and not a record.